**`context_window` in Claude Code hook input**

`context_window` is an object in the JSON input of a Claude Code hook, a handler that runs automatically at a lifecycle event. Its `context_window_size` field is the model's context window in tokens, such as `200000` or `1000000`. The auto-compact window can be smaller than this number. The object is present for events such as `PreToolUse`, `PostToolUse`, `PermissionRequest`, `Stop` and `SubagentStop` on Claude Code v2.1.345 or later.

```json
{ "context_window": { "context_window_size": 200000 } }
```